For the tool runner in the Claude SDKs, a beta helper that loops through tool calls automatically, `schema_enforcement_failed` works as an exit signal. Models later than Claude 5.5 can return this stop reason in the rare case that a response doesn't match your schema. The loop then ends, with one exception: it doesn't end if your code changes the messages in that same turn. Requests that set a JSON output format may get a parse error raised instead. To retry, build a new runner and leave the failed turn out of its messages.